**Q: Which script builds the HTML report for `/claude-api hillclimb`? Node only?**

There are two scripts, and the choice depends on what is installed. Use `shared/evals/report/build-report.mjs`, the full viewer, when it is on disk. Otherwise fall back to `shared/evals/report/build-report-lite.mjs`, the lite builder. Both paths are relative to the claude-api skill's base directory, so resolve them from there and not from your project root.

Node is not required specifically: either script runs with `node` or `bun`. Point the one you choose at the flow directory, `.claude/hillclimb/<flow>/`, which holds the recorded rounds of the eval improvement loop.